**Q: I pushed `sshHostCommands` through server-managed settings like everything else, and no connections showed up in Claude Desktop. Why?**

Claude Desktop ignores that key in server-managed settings. It reads `sshHostCommands` from the managed settings file or MDM policy on the computer, so deliver it there. The key gives users SSH connections whose host comes from a command, and these sit alongside the users' own connections.

Also check the requirements. On macOS or Linux, users need Claude Desktop v3.6556.0 or later. On Windows, they need v4.16336.0 or later, and Desktop also has to connect through the OpenSSH client. On every platform, the user must be signed in with a Claude account.